A systems administrator at a university library has the ID of one account in his Claude organization written in a handover note. He wants to look at that single record and then change it, without paging through all the others. The beta Service Accounts endpoints of the Claude API give each service account its own path, ending in its ID. Sending **GET** to that path retrieves the account, and sending **POST** to the very same path updates it.

```
GET  /v1/organizations/service_accounts/{service_account_id}
POST /v1/organizations/service_accounts/{service_account_id}
```

He replaces `{service_account_id}` with the ID from the note. For both the retrieval and the update he has to authenticate with an OAuth access token that has the `org:admin` scope, obtained from `ant auth login --scope org:admin` or a workload identity federation rule. Admin API keys are not accepted on either call.